**Pair-debugging notes: a Safety Cases API job on Claude Platform on AWS**

Two engineers, Ines and Tomasz, worked through a new job in one afternoon. The job lists Safety Cases and then sends message reads, meaning requests to read a flagged message.

**The list call returned 404.** Tomasz assumed that the organization had no cases. Ines pointed out that a 401, 403, or 404 on a list request calls for comparing the setup with each step of the API's "Get access" instructions. They found a step they had skipped, and listing began to work.

**The first message read returned 403.** Tomasz had advice from another team to check the access token for flagged messages and the IP allowlist. That advice is for Claude Platform. On Claude Platform on AWS, and on Claude Models on Google Cloud (Anthropic managed), a 403 on a message read sends you back through every "Get access" step, so they went through the steps again and corrected their setup.

**One older message kept returning 503.** The workspace had no customer-managed key to check. Ines noticed that the message had been sent before the workspace began using its safety data bucket, which on Claude Platform on AWS can keep this error coming back. They stopped retrying and investigated through their own logs.

**Two messages returned 404 even after a later retry.** For AWS and Google Cloud, the possible causes of a lasting 404 include a message sent with a user profile, one sent before the workspace's safety data bucket came into use, and one sent before message reads became available on the platform. One of the two had been sent with a user profile, and the other predated the bucket.